The sign-in prompt for MCP servers and connectors was added in Claude Code 2.1.349, released December 16, 2026. It appeared when a Model Context Protocol (MCP) server or a claude.ai connector asked for authentication during a tool call, meaning at the moment Claude was using one of that server's or connector's tools. Both kinds of integration triggered the same prompt to sign in.